A screenshot returned by a custom driver for Claude's browser toolset (beta) states its image format alongside the pixels. The SDK example encodes a PNG as base64, stores it in `data`, and declares the format as `"image/png"`. The key for that format depends on the language: the TypeScript SDK uses camelCase `mediaType` and the Python SDK uses `media_type`. Both are fields of `BetaScreenshotResult`. Here `this.backend` is your browser wrapper.

```typescript
return { data: await this.backend.pngBase64(input.tab_id), mediaType: "image/png" };
```